**JWKS and signing keys for Claude Tag gateway tokens**

The JSON Web Key Set (JWKS) supplies the keys a gateway uses to verify signatures on Claude Tag federated agent access tokens. Its location is named in this discovery document:

```
https://identity.anthropic.com/agents/.well-known/openid-configuration
```

The gateway accepts the ES256 algorithm only and picks the key whose ID matches the token's `kid`. When the `kid` is unknown, it fetches the JWKS again before deciding to reject the token.